**Decision guide: which part of the Sentry plugin for Claude Code fits the task**

The Sentry plugin for Claude Code, a debugging and error monitoring plugin, has four named components: two commands, one agent and one skill. The choice among them depends on what you start with.

| You start with | Component | Type | What it does |
|---|---|---|---|
| A question in ordinary words | `/seer` | Command | Takes a natural language query |
| A project name | `/getIssues [projectName]` | Command | Retrieves that project's recent issues |
| Several Sentry issues | issue-summarizer | Agent | Analyzes them in parallel |
| A GitHub Pull Request | sentry-code-review | Skill | Analyzes and fixes detected bugs |

Choose `/seer` when you can phrase the need as a question or a request. "What are the top errors in the last 24 hours?" and "Show me unresolved issues assigned to me." are both examples of text that follows the command.

Pick `/getIssues [projectName]` when you already know which project matters and want its recent issues. The input here is a project name, where `/seer` expects a query.

The issue-summarizer agent suits cases with more than one issue to study, because parallel analysis of multiple issues is its function.

For code under review on GitHub, the relevant component is the sentry-code-review skill. The plugin's marketplace listing says this skill works automatically, analyzing the bugs detected in GitHub Pull Requests and fixing them.